**Which role do tool results use in the Claude API?**

*I'm porting code from another provider, where I send function output with `role: "tool"`. I assume Claude has the same thing, or maybe `role: "function"`?*

Claude uses neither. Some APIs split tool use off from the conversation or give it a special role, but the Claude API builds tools into the ordinary `user` and `assistant` messages. Claude's request to run a tool is a `tool_use` block in an `assistant` message, and your answer is a `tool_result` block in a `user` message:

```json
{
  "role": "user",
  "content": [
    {
      "type": "tool_result",
      "tool_use_id": "toolu_01A09q90qw90lq917835lq9",
      "content": "15 degrees"
    }
  ]
}
```

When porting, convert each tool-role message into a block of this shape, with `tool_use_id` set to the `id` of the `tool_use` block it answers.